Cursors returned by the Claude Enterprise Analytics API's cost and usage endpoints are bound to the query that issued them. A cursor is the marker passed back to continue a paginated result. If the date range, `order_by`, `group_by[]`, `products[]`, or any filter changes and an old cursor is sent along, the request returns a 400 error. Hold the parameters steady for the whole sequence of pages. To use different ones, begin again at the first page and send no cursor.